**New to Compose. I have an old and a new release directory for self-hosted Claude Managed Agents. Which `.env` gets the replacement for the sample server API key?**

Both of them. When you upgrade from 0.17.0 or earlier with the sample key, set `CMA_SERVER__API_KEY` in the old `.env` and in the new one. Your clients and your own workers should already be stopped, with no session running.

Go to the Compose directory of the release that's running, which is the new directory if the upgrade is done. Save the logs, because the restart erases them, and then restart the server:

```bash
docker compose logs --no-color > incident.log
docker compose up -d
```

Give your clients the key, then start them and your workers again.